Starting with nothing and ending with a tested commerce agent involves several jobs, and the Claude Code plugin in the open-source Claude for commerce blueprint has four commands for them. Creating a shopping agent, a merchant agent, or both is done with `/scaffold-commerce-agent`. Extending an agent by one flow calls for `/add-commerce-flow`. Building an eval suite belongs to `/author-commerce-evals`. Checking an agent already in use against the reference is handled by `/review-commerce-agent`.